**Q: What's the safe way in Python to serialize a dict or a collection of tags into a prompt that I want Claude to cache?**

Serialize deterministically. Claude API prompt caching compares the prefix byte for byte, so equivalent data written in another order counts as a different prompt. For JSON, sort the keys:

```python
json.dumps(d, sort_keys=True)
```

Calling `json.dumps(d)` without `sort_keys=True` is a known silent invalidator, a pattern that breaks caching without producing any error. Iterating over a `set` is another, because the resulting order is non-deterministic. Avoid looping over a set in any code that feeds the prefix, and give your tags a fixed order instead. Tool definitions deserve the same care: sort them by name.